**If I enable the newer billing scope in the Console, do our legacy customers get upgraded automatically?**

No. The Console change is only the first of three steps, and the customer has to take part in the last. In Claude Platform's Linked billing (beta), someone who approved only the deprecated `org:billing_attribution` scope has no tokens of their own until you do the following with the Admin role:

1. Open the app's **Permissions** tab, then switch on `billing:attribution` under **Billing** as well as **Offline access**.
2. Confirm that the app has a default workspace, where requests with a customer's own access token run.
3. Send the customer through approval again, requesting `billing:attribution offline_access`.

Keep `org:billing_attribution` out of that request, because mixing it with those scopes gets `invalid_scope`.